**Which MCP lists can arrive in pages**

A Model Context Protocol (MCP) client that asks a server what it offers may get the answer one page at a time. That can happen when listing available tools with `tools/list`, available prompts with `prompts/list`, available resources with `resources/list`, or resource templates with `resources/templates/list`. These are the operations for which specification version 2026-07-28 supports pagination, with a `nextCursor` token in the response when more results exist.